**Questions and answers on Zoom's feature-specific samples**

These answers come from the list of official Zoom repositories included in the partner-built Zoom plugin for Claude, part of Anthropic's knowledge-work-plugins repository.

*Which Team Chat samples connect to business or data systems?*
Oracle ERP is integrated by `zoom-erp-chatbot-sample`, and Snowflake with Cortex by `zoom-teams-chat-snowflake-sample`.

*Is there a search bot for Team Chat?*
Yes. `Zoom-Chat-Neural-Search-Assistant-Sample` is a search bot that uses Cerebras and Exa.

*What other example bots exist?*
Photos from Unsplash are sent into Team Chat by `unsplash-chatbot`, cat photos are the subject of `catbot`, and voting is handled by `vote-chatbot`. A separate sample, `zoom-team-chat-shortcut-sample`, is a shortcut for recording management.

*Can meeting transcripts be turned into action items?*
That is the purpose of `zoom_rtms_langchain_sample`, which pairs LangChain with transcripts. It belongs to the group for RTMS, Zoom's Real-Time Media Streams, next to `rtms-meeting-assistant-starter-kit`. Another meeting assistant powered by RTMS, `arlo-meeting-assistant`, is listed with the Zoom Apps SDK samples.

*Which Zoom App sample runs on Firebase?*
The serverless example, `zoomapps-serverless-vuejs`, does.

*Where are the Zoom App modes demonstrated?*
A text editor in `zoomapps-texteditor-vuejs` demonstrates Collaborate Mode. The Layers API and Immersive Mode are the topic of `zoomapps-customlayout-js`, and `zoomapps-cameramode-vuejs` covers Camera Mode together with Immersive Mode.